**Remove Workspace From Service Account**

Remove Workspace From Service Account is a beta Claude API endpoint that takes a workspace away from a service account. It uses the DELETE method and has two path parameters, `service_account_id` and `workspace_id`:

```
DELETE /v1/organizations/service_accounts/{service_account_id}/workspaces/{workspace_id}
```

An OAuth access token with the `org:admin` scope is required, and Admin API keys are not accepted.